**Telling the Claude Code version from a `claude rm` refusal**

When `claude rm` keeps a Claude Code background session over unpushed worktree commits, the layout of its output depends on the version. A commit summary printed on the `kept` line itself, rather than on a detail line beneath it, comes from a release before v2.1.268. On those older releases, a failure to summarize the commits left the `kept` line reading `worktree has commits that are not pushed anywhere`.